IPE stands for Information Produced by the Entity, the report or data underlying an IT-dependent manual control (a manual control that relies on system-generated information). The audit-support skill in Anthropic's finance plugin calls for two tests of such a control: a test of the manual control itself, covering review, approval and follow-up on exceptions, and a test of the completeness and accuracy of the IPE. Testing the IPE confirms that the data the reviewer relied on was complete and accurate.